`store.credentials_encryption_keys_retiring` holds earlier encryption keys that a self-hosted Claude Managed Agents server can still decrypt with during a key rotation. It is environment only, set as `CMA_STORE__CREDENTIALS_ENCRYPTION_KEYS_RETIRING`, and the server doesn't start if the setting is in the YAML file. It has no default, applies only with `store.backend: postgres`, and needs `store.credentials_encryption_key`, the key that encrypts stored credentials, to be set too.